**Append the change instead of editing the prefix**

Prompt caching on the Claude API is a prefix match, so anything added after the cached portion leaves it intact. Three normally invalidating changes exploit this: tool definitions, system prompt content and `effort`. Each leaves the top-level request alone and travels later in the conversation. Support for one does not imply support for the others. Claude Opus 4.8, for example, accepts the instruction form without a beta header and the tool form behind `mid-conversation-tool-changes-2026-07-01` or `inline-tools-2026-09-15`, but not the effort form. The vehicle in all three cases is a system message inside `messages[]`.